**Locating the project that holds a meeting's notes**

The Claude Meetings assistant writes its notes to a Claude project, and Anthropic's Compliance API identifies that project with a tagged ID like "claude_proj_01HX...". Not every record has one: a start that failed early, a stop before the assistant was tied to a project, or an update for an untied assistant all leave it out. In `GET /v1/compliance/activities`, the ID is the `claude_project_id` field of `meeting_assistant_started`, `meeting_assistant_stopped` and `meeting_assistant_updated` activities.